# Questions about how the amendment-history skill builds its picture of a contract

These answers describe the amendment-history skill in the commercial-legal plugin of Anthropic's claude-for-legal repository.

**What does it pull from each document?**
In Step 2, called "Read and index", Claude is instructed to go through the documents chronologically and record four things for each: the document type, such as base agreement, numbered amendment or addendum; the execution date; the parties; and the provisions that were explicitly modified, added or deleted.

**Why record the parties every time?**
The skill asks Claude to confirm that they match across all of the documents. If a new party was added or a party's name changed, that is flagged.

**Will I see the index?**
No. The working index is built before any output is produced and is used internally to drive that output. The skill tells Claude not to show it to the user.

**Where do I find each clause's present position?**
In Mode 1, the summary of all changes, this appears in the "Net current state" table. Its columns are Provision, Current position, §Ref and Last changed. For an amended clause the last column gives the amendment and its date. For a clause that is unchanged from the base, it points to the base agreement.

**Does the table say whether a position meets our playbook?**
It does not. The skill is purely historical and makes no comparison with the playbook kept in the plugin's CLAUDE.md. That comparison is the work of a different skill, vendor-agreement-review.

**Can it write the next amendment?**
No. Drafting new amendments is one of the things the amendment-history skill states that it does not do.